If a transcript export fetches its first page on Monday at 09:00 and tries to continue on Tuesday at 10:00, the request fails with 400 Bad Request. The Claude Compliance API, which serves Claude Enterprise organizations the transcripts of local sessions (sessions on users' machines), counts 24 hours from a walk's first page and then expires that walk's cursors. Recovery means starting over from the beginning, and the restarted walk follows the retention boundary as it now stands. To restart, call the local session messages endpoint again and leave out the `page` parameter.